A pottery studio's kiln software can produce a picture of each firing curve. So far the developer has been summarizing the curve in a sentence for Claude, assuming that a function result can only be words.

The beta tool runner in Anthropic's SDKs, which executes tools when Claude calls them, accepts two forms of result, depending on the SDK's tool signature. One is a plain string, which becomes a single text content block. The other is content blocks, which may be text, image, or document blocks.

Where the tool signature allows content blocks, the kiln tool can return the curve as an image block, and a glaze data sheet could come back as a document block. That makes the result multimodal. A simple lookup such as the kiln's current status can stay a string.